An advisor's thread in Claude Managed Agents (beta) doesn't use async tools, and neither does the thread of an outcome evaluation, even when the session has them. Advisors are still supported in such a session. The thread that consults an advisor model stays `running` during the consultation, and a message can wait for the advice.